**Q: I came across "Tines 3B" on claude.com. What is it?**

Tines 3B is an enterprise AI platform powered by Claude, and it is listed on the Claude Marketplace on claude.com. Its stated purpose is to let organizations "build, deploy, and operationalize AI software securely, with enterprise-wide visibility and control." The software in question is applications, agents and workflows that Claude powers. The visibility and control are aimed at IT and Security teams, who, according to the listing, get centralized oversight of credentials, execution, usage and costs.